**Q: Every Compliance API call needs an API key, as far as I know. So how is my colleague reading a flagged message without one?**

Your colleague is probably sending an access token. A flagged message read that carries an access token needs no API key.

This changes how you interpret a failure. A 401 from the Compliance API ordinarily means that a Compliance Access Key (`sk-ant-api01-...`) or Admin API key (`sk-ant-admin01-...`) didn't authenticate. On a token-based flagged message read, the 401 is about the token: it is invalid, it has expired, or it was revoked. When that read fails with 401, investigate the access token rather than your keys.